A revenue operations analyst new to the team is about to approve a bulk action and asks what she could not take back afterward. The contact-actions skill in the Common Room plugin has Claude spell that out in the approval request, matched to the destination chosen.

A sequence, cadence or flow sends real outreach immediately and then on its schedule. A HubSpot workflow runs its own automation and can send emails by itself. A Salesloft AI email task queues an email that the rep reviews and sends. A CRM export overwrites fields on records that already exist. Messages from RoomieAI, Common Room's AI, that the seller edited remain on the contact for later enrollments, and any message lacking a saved edit is written by RoomieAI at send time. If she is exporting, the overwrite warning is the one Claude must state.